Support agents at an online retailer are tired of clicking a confirmation every time Claude uses Slack. Their team lead, Bea, also wants Google Drive out of Claude's reach for this team.

Both goals map to connector permission levels on a Claude Enterprise custom role, set on the role editor's Connectors tab. "Always allow" makes every tool on the connector available and lets members set their own approval to "Always allow," which skips the per-call confirmation. Each agent still makes that choice in their personal approval menu. "Blocked" hides the connector or tool, so Claude can't see it or call it.

The agents' role gets Slack at "Always allow" and Google Drive at "Blocked." This applies to members whose role is "Custom," and a stricter organization-wide tool policy prevails. Claude Cowork gates write-capable tools with a separate organization setting.